Sending a file from Claude to a connected app, or saving a file out of that app, is handled by a beta feature called file transfers. If the app is attached through a custom connector, meaning a link to a remote Model Context Protocol (MCP) server that you connected or built, that feature is unavailable, and Claude has no file transfers to use with it.